**A new customer arrives with a bucket name ready**

Having a bucket name and region in hand doesn't yet let you set up that customer's storage. Onboard the customer first, then wait for Anthropic's approval of the customer's user profile. Claude Platform requires both before a customer's own Amazon S3 or Google Cloud Storage bucket is set up for Enterprise Frontier Safeguards (EFS). Together, the two conditions make up the prerequisite called the approved user profile.